Every upward tick in a plant-care advisor's eval scores gets painted green by the developer's script, and teammates now believe all eight prompt changes helped. The advisor runs on the Claude API, and the changes came from a hillclimb, in which each round tries a change and scores it on the eval set.

An extra results page in Claude Platform's hillclimb workflow (a static HTML page beyond `report.html`) handles emphasis more strictly. Colour and bold go only on score changes that clear noise. Each score also has its interval, or the words "within noise", placed right beside it. For the plant-care page, that means removing the rule "higher is green", printing the qualifier next to every score, and leaving in plain type any change that does not clear noise, so that chance movement is not read as progress.